# Test plan: a dashboard that labels why a thread went idle

The dashboard under test consumes events from Claude Managed Agents sessions (beta, header `managed-agents-2026-04-01`) with async tools, in which scripts make the agent's tool calls and can stay open after a stop. Cases 1 to 3 assume that no message arrives after the stop, so the thread idles once every script has ended or needs an answer. Errors that come as a thread starts to run again are excluded, because they idle differently.

**Case 1: all scripts have ended.** Expect the stop's own reason, such as `budget_reached` or `retries_exhausted`.

**Case 2: budget stop with a waiting call.** Expect `requires_action` first. After the answer, the script either continues or is ended by the server. Expect `budget_reached` only when no script remains open.

**Case 3: any other stop with a waiting call.** Expect `requires_action` and no later idle event with the stop's reason, so the dashboard must not wait for one. A subagent's thread must not be shown as terminated, and the agent can continue after an answer or message.

**Case 4: refusal, no script open.** The idle reason can be `end_turn`. Assert a refusal in `stop_details` (`stopDetails` in Java and PHP, `StopDetails` in C# and Go) only if the refusal had a category or an explanation.

**Case 5: refusal with a waiting call.** The `requires_action` event reports the refusal even with no category or explanation. Replay several idle events before the next model request and assert a count of one, since they can repeat it.

**Case 6: refusal while a script works.** Expect no report yet, because only idle events carry refusals. If the agent reads a message before the thread idles, expect no report at all.